A postdoc rehearses his project talk for colleagues, and they politely say it felt like a list of assays. He wants to know what is missing. The scientific-problem-selection skill in the Bio-Research plugin (anthropics/knowledge-work-plugins) answers in Skill 8, Integration and Synthesis, whose core principle is "Tell a compelling story with your choices." Its stated reason is that humans love stories. Under Skill 8, the postdoc checks his project for six elements. The setting supplies background and problem framing. The problem statement names the question. The new idea or approach gives his angle. Iteration shows the back-and-forth of questions and findings. The conclusion says what was learned, what is now possible, or both. Passion means authentic enthusiasm. Whichever of the six his talk lacks is the part to add.